**Timeline: plugin changes for Claude Enterprise organizations in late 2026**

**Before November 30, 2026.** The Claude Enterprise switch now named "Plugins and skills" was earlier called "Skills". With that switch off, synced plugins were already blocked in chat.

**November 30, 2026.** The block widened to Cowork and the Code tab in Claude Desktop. Because "Plugins and skills" is the renamed Skills switch, the wider block also reaches organizations that had turned Skills off at an earlier point.

**December 7, 2026.** Anthropic published a Claude changelog entry titled "The Plugins page is now available on Enterprise plans". It summarized the change this way: "Enterprise plans now get one Plugins page for everything you add to Claude, with your own plugins listed first." As of that date the rollout was under way, reaching Enterprise plans in the web and desktop apps, with the page on by default.

**The remedy described on December 7.** For an Enterprise organization whose synced plugins are blocked, the fix belongs to its owners. They get plugins back in Claude Desktop by turning on two settings together: "Plugins and skills" and "Cloud code execution and file creation".